**Piloting Claude's pull request fixes with a few authors**

To try PR Steward, which commits Claude's fixes to pull requests, with a small group first, restrict it to named authors: choose **Listed users only** and type in their GitHub usernames. The broader alternative is **All eligible authors**. On GitHub Enterprise Server, the username that counts is the one on that instance, and a person who is also an author in the organization's github.com repositories needs both names entered. These choices belong to **Runs for**, found beneath the **Steward** switch on the Claude Ship page.